**Q: We're adding MCP Apps support to our host, and when a server's UI does something odd I want to be able to trace what it sent us. Is there one place to watch?**

There is. SEP-1865 (MCP Apps, created 2025-11-21, Final status) routes all communication from the UI to the host through JSON-RPC, the Model Context Protocol's base message protocol, and those messages can be logged. The SEP calls this mitigation "auditable messages" and includes it among its security measures for hosting interactive content from potentially untrusted MCP servers. Logging that channel gives you a record of what the UI sent to your host. For authoritative requirements, use the current specification, since the SEP preserves only the design as accepted.